The Zoom plugin is a partner-built Claude plugin for planning, building and debugging Zoom integrations, kept in the GitHub repository anthropics/knowledge-work-plugins. Among its skills is rivet-sdk, which carries a reference file titled "Rivet Versioning and Compatibility" (`references/versioning-and-compatibility.md`). That file deals with upgrading the `@zoom/rivet` package. It does not define a separate upgrade procedure from scratch. Instead it directs the reader to the plugin's standard SDK upgrade workflow in `general/references/sdk-upgrade-workflow.md`, then adds guidance specific to Rivet.